**Requirements: choosing who notifies a member about their usage request**

*Scope.* An organization on Claude Enterprise posts decisions about spend limit increase requests to its own chat tool, using the Spend Limits API with an Enterprise Admin API key.

**R1. Intake.** The tool never creates requests. Members open them by clicking **Request more usage** in claude.ai, and the tool finds them with `GET /v1/organizations/spend_limit_increase_requests` (scope `read:spend_limits`). New requests have status `pending` until an admin acts.

**R2. Decision card.** Each card displays the member's current effective spend limit and period-to-date spend, taken from the request's live `spend_summary`. When that field is `null` because it could not be computed, the card says "spend details unavailable" and still lets the admin decide.

**R3. One message per decision.** Anthropic emails the member by default on both approval and denial. Since the chat tool delivers the news itself, it passes `suppress_notification: true` on these calls (scope `write:spend_limits`):

```text
POST /v1/organizations/spend_limit_increase_requests/{id}/approve
POST /v1/organizations/spend_limit_increase_requests/{id}/deny
```

For members who aren't in the chat tool, the flag is left off so that Anthropic's email still goes out.

**R4. Denial wording.** The message states that an admin declined this request, that the member can send another one right away, and that an admin can raise the limit directly at any later time. It must not describe a waiting period, because a denial imposes none.

**R5. After the decision.** The tool does not re-read a `denied` request for spend figures, as its `spend_summary` is `null`.